A city library's reading-recommendation tool is being drawn up for Microsoft Foundry. The architecture diagram shows two models side by side, Claude Sonnet 5.6 for quick suggestions and Claude Opus 5.6 for longer reading guides, both labeled "Hosted on Azure".

One label is wrong. Foundry has two hosting options for Claude, Hosted on Anthropic and Hosted on Azure, and not every model offers both. Claude Opus 5.6 is Hosted on Anthropic only. Claude Sonnet 5.6 is available either way.

To keep both models on one hosting option, the developer must pick Hosted on Anthropic. Otherwise Claude Sonnet 5.6 can stay on Hosted on Azure while Claude Opus 5.6 uses Hosted on Anthropic. The choice also affects tools: Hosted on Azure supports only the basic `web_search_20250305` and `web_fetch_20250910` versions.